**New to plugins here. I installed one in Claude Code and its bundled server never came up. What does "needs configuration" mean?**

The plugin includes its MCP server as an MCPB bundle, a packaged server file ending in `.mcpb` or `.dxt`. A bundle has its own manifest, where a `user_config` block can list settings the server needs from you. If one of them is required and has no saved value, Claude Code doesn't start the server, and the **Errors** tab in `/plugin` shows:

```text
Bundled MCP server "<name>" was not started: it needs configuration
```

The fix is to supply the missing value. For a plugin from a marketplace, open `/plugin`, select the plugin on the **Installed** tab, and choose **Configure**.